**Requesting alternative orderings on click**

To have each topic in a course map report other common sequences when selected, a teacher can spell out that behavior in the request. One working line is: "If I click a topic, tell me if there's another common way to order it." In the sample prompt for a 15-week Intro to Macro syllabus, this line follows a request to chart the real dependencies among topics and to show the flexible and locked parts of the order. Together they form an example prompt for Claude's clickable syllabus map.